Priya keeps a second checkout of her mobile app's repository for a release branch, created with git as a linked worktree (an extra working directory attached to the same repository). She wants Claude to fix a few files in that checkout while she works on something else.

A Claude Code background session fits this job. It is a full conversation that keeps running without a terminal attached, and she can dispatch it from agent view (research preview), opened with `claude agents`. Claude Code v2.1.251 allowed Claude, and the subagents it spawns, to edit files inside a linked git worktree from a background session that hasn't moved into a worktree itself. On v2.1.251 or later, Priya types a prompt that points at the files in her release checkout and checks the session's row for the result.